**Why splitting a URL string isn't enough**

Finding a hostname with a plain string split is a weak basis for a security decision; each URL should be parsed the way the browser parses it. Other concerns sit beside that one. Page content can supply attacker-chosen hostnames and URLs. Unintended schemes go unchecked by the SDK. Redirects, forms, link clicks and page-initiated requests are visible to the driver alone, and some traffic needs egress rules on the container. A production URL policy for the browser toolset (beta in Anthropic's Python and TypeScript SDKs) has to account for all of these areas.